A volunteer on a neighborhood council has a 90-page planning report to discuss on Thursday. His usual method is to read the first page of each chapter and hope nothing important is buried further in.

Claude fits this job. According to a reference answer in the evaluation set of the July 2024 Claude Cookbook guide "Retrieval augmented generation", Claude can summarize uploaded PDF documents, which makes long documents easier to digest without reading everything. The volunteer uploads the report as a PDF and asks Claude for a summary, for example: "Summarize this report and list its main recommendations." He gets the substance of the document in a shorter form and can then choose which chapters deserve a full reading before the meeting.